**Letting a Claude-written script call your tools**

Two edits to the tools list of a Claude Messages API request let Claude call your tools from a script: include the code execution tool, which runs the script in a container, and mark each tool the script may use. This Python example marks two existing tool definitions:

```python
CODE_EXECUTION = "code_execution_20260120"
TOOLS = [
    {"type": CODE_EXECUTION, "name": "code_execution"},
    {**LIST_EMPLOYEES, "allowed_callers": [CODE_EXECUTION]},
    {**GET_EMPLOYEE_HOURS, "allowed_callers": [CODE_EXECUTION]},
]
```

The marker is the `allowed_callers` field, whose value must be version `code_execution_20260120` or a later one. Together these edits set up the tools for programmatic tool calling, which is unavailable on Claude Haiku 4.5 and, as of October 2026, excludes `strict: true` tools.